Settings for Claude Tag can arrive by two routes: people working in claude.ai or Slack, and a pipeline of scripts or Terraform configuration that calls the Claude Tag API, a beta limited to Claude Enterprise organizations. When the pipeline should be the route that mainly counts, one organization-wide setting closes off most of the manual route, with some exceptions. That setting is Claude Tag read-only mode.